# Four Habits to Unlearn When Using the Claude Files API from TypeScript

Developers who last touched the Files API in its beta period, or who guess at its shapes, tend to carry the habits below. The Files API stores uploads that Messages API requests reference by `file_id`.

**Habit 1: sending `files-api-2025-04-14`.** This beta header belongs to older code. Current code omits it and uses `client.files` directly, on SDK 0.119.0 or later.

**Habit 2: planning to extend an expiry afterward.** The `expires_in_seconds` upload parameter is set once and cannot be edited. It takes a whole number of seconds, counted from the upload, no lower than 3,600 (1 hour) and no higher than 7,776,000 (90 days).

**Habit 3: nesting document options inside `source`.** For an uploaded file, `source` contains `type` and `file_id`. The `title` and `citations` properties go one level up, on the `document` block. In this request, `uploaded` is the object returned by `client.files.upload`:

```typescript
const response = await client.messages.create({
  model: "claude-opus-5-6",
  max_tokens: 16000,
  messages: [
    {
      role: "user",
      content: [
        { type: "text", text: "Summarize the key findings in this report." },
        {
          type: "document",
          source: { type: "file", file_id: uploaded.id },
          title: "Q4 Report",
          citations: { enabled: true },
        },
      ],
    },
  ],
});
```

**Habit 4: treating `response.content` as a string.** It is a collection of blocks, each with a `type`. To print the answer, iterate over the blocks and output `text` from those whose type is `"text"`:

```typescript
for (const block of response.content) {
  if (block.type === "text") console.log(block.text);
}
```